# Test plan: an MCP App view inside Claude's side panel

These manual tests cover an MCP App view, one rendered instance of the app's UI, that declares both `inline` and `fullscreen`. Run them in Claude on the web or Claude Desktop, in a conversation that has the side panel, since the panel isn't available in every organization or conversation. The view's TypeScript, using the MCP Apps SDK, includes a button for going back:

```ts
backButton.addEventListener("click", async () => {
  const { mode } = await app.requestDisplayMode({ mode: "inline" });
  console.log(`Claude set the display mode to ${mode}`);
});
```

| # | Action | Expected result |
| - | - | - |
| 1 | Open the view in the panel | The panel takes about half the chat area's width by default, and the layout fits |
| 2 | Drag the panel's edge to its narrowest | The layout is usable at the minimum of about 320 pixels |
| 3 | Inspect the edge next to the conversation | Controls sit within `safeAreaInsets`; Claude reports an inset on this edge |
| 4 | Request `fullscreen` from the panel | The call returns `fullscreen`, and the view doesn't leave the panel |
| 5 | Click the back button | The view returns to the conversation in `inline` mode |
| 6 | Click the back button in the panel while an approval or sign-in prompt is open | Claude refuses, and the view remains in the panel |
| 7 | Request `sidebar`, which the SDK doesn't define | No `mode` comes back; the promise rejects with an invalid params error |

Tests 6 and 7 fail in different ways. The refusal in test 6 resolves with the view's existing mode, while the undefined value in test 7 causes a rejection.